# Troubleshooting guide: memory sync surprises in docker-memory

In the `docker-memory` demo of the anthropics/claude-quickstarts repository, the Python SDK's `EnvironmentWorker` syncs a session's memory store, a server-held set of files that outlives the container, with a directory under `/mnt/memory/`. Several behaviors that look like faults are part of how that sync is designed.

**A deleted file is still on the server.** Deletes are delayed. The SDK passes a local delete to the server only once the file has remained absent for 30 seconds and a re-check has been made.

**The memory directory was wiped and the files came back.** This follows from the same delete rule: a wiped directory is downloaded again, and the store is not emptied.

**A local edit was replaced and a warning appeared.** Reconciling, meaning comparing the directory with the server, works one file at a time. A change made only locally goes up, and a change made only on the server comes down. When both sides changed the same file, the server's version is taken and the SDK warns.

**A session died partway through.** A session that ends cleanly gets one last reconcile. One that dies mid-run gets a push-only flush instead, and that flush is bounded.

**An unfamiliar `.anthropic-memory-store` file sits in the mount.** It is a marker that every mount contains, and the SDK relies on it when deciding to trust the folder. It does not sync to the server, so it stays a local file, and an agent can leave it alone.